Sales reps use a deal-coaching sidebar that follows each account for a whole quarter. Its developer built a prototype on the Claude API with Claude Mythos 5.2, summarizing old calls and keeping the latest messages exact, and now plans to ship on Claude Platform on AWS. The technique is keep-tail compaction, a Messages API beta that requires `compact-2026-09-04`, and it is available on that platform. The model choice has to change, however, since no Claude Mythos model is listed for the feature on Claude Platform on AWS.

The supported models there are Claude Fable 5.2, Fable 5.1, Fable 5, Opus 5.6, Opus 5.5, Opus 5, Opus 4.8, Opus 4.7, Opus 4.6, Sonnet 5.6, Sonnet 5.5, Sonnet 5, Sonnet 4.6 and Haiku 5.5. With one of these fourteen, the app compacts only the older messages and puts the returned block in front of the kept turns.